A Python job that must sever one user's lasting link to an app needs three things under signing in with Claude (beta): that user's newest refresh token, the app's client ID, and client authentication. With a client assertion as the authentication, the `httpx` call looks like this:

```python
import os
from pathlib import Path

import httpx

assertion_file = Path(os.environ["CLIENT_ASSERTION_FILE"])
body = {
    "token": os.environ["USER_REFRESH_TOKEN"],
    "client_id": "clid_01ABcDeFgHiJkLmNoPqRsTuV",
    "client_assertion_type": "urn:ietf:params:oauth:client-assertion-type:jwt-bearer",
    "client_assertion": assertion_file.read_text().strip(),
}
response = httpx.post("https://auth.claude.com/v1/oauth/revoke", json=body, timeout=10)
ended = response.json()["revoked_connection_ids"]
```

After a successful response, `ended` lists any sign-in connection that was unlinked. The URL being called is the revocation endpoint.